**Why Claude Code turns away a gateway with a public address**

Settings pushed from a gateway land on a developer's machine, and they can include hooks that execute shell commands. A malicious server on the public internet could abuse that if someone signed in to it by mistake. To lower this risk, Claude Code rejects a Claude apps gateway at sign-in whenever its hostname resolves to a public IP address. Being unreachable from the internet doesn't exempt such an address, so a refused sign-in can happen with a gateway that outsiders cannot contact. The gateway you run yourself also belongs off the internet.